The operations director of a small software firm lists what she wishes Claude could reach: Slack threads, the customer relationship system, the code repository and a scheduling tool her own staff wrote. She asks which part of Claude's toolkit handles that kind of access.

Anthropic's "Skills explained" guide of March 5, 2026 points to MCP, the Model Context Protocol, an open standard for connecting AI assistants to external systems. It recommends MCP in four cases:

- Accessing external data, such as Google Drive, Slack, GitHub and databases
- Using business tools, such as CRM systems and project management platforms
- Connecting to development environments, including local files, IDEs and version control
- Integrating with custom systems, meaning proprietary tools and data sources

Her Slack threads fall under the first case, the customer system under the second, the repository under version control and the in-house scheduler under custom systems.